**Q: A teammate told me that any edit to a cached Claude prompt throws away the entire cache. True?**

No. In the Claude Messages API, invalidation only travels forward. Each `cache_control` marker is a cache breakpoint that ends a cached segment. When you change the content at one breakpoint, you lose that segment and every segment after it, and the segments before it remain valid.

Picture a prompt ordered tools, instructions, documents, conversation. An edit to the instructions invalidates the instructions, documents and conversation, yet the tools are still read from the cache. An edit to the conversation costs only that last segment.

One warning for live conversations: on models with preserved thinking, editing earlier content can produce a 400 error when the request sends thinking blocks back. Send changes in a new message on those models.